**Agent SDK build of the Claude for commerce merchant agent. Where does a human sign off on a staged change?**

At a confirmation prompt in the Agent SDK console. A staged change is a write that the merchant agent has proposed but that hasn't been applied, and each runtime of the open-source Claude for commerce blueprint has its own approval mechanism:

| Runtime | How a person approves |
| --- | --- |
| Messages API | A button in the merchant portal |
| Claude Agent SDK | A confirmation prompt in the console |
| Claude Managed Agents | An always-ask permission policy on the apply tool |

All three are outside the conversation, since a chat message cannot approve a change.